**Replacing a home-made login script with the real test**

To prove that login works, a construction firm's developer began writing a script that imitates each step of the OAuth exchange for her project-scheduling MCP server. The server sits behind an MCP tunnel in Claude Enterprise, and an Owner has already added its connector, the entry that points Claude at the server.

No script is needed. The sign-in test is to connect the connector from your own connector settings in claude.ai. A real connection involves both callers in the sign-in: the browser, which calls the authorization endpoint, and Claude, which calls endpoints such as the token endpoint.

She uses a device that can reach the authorization endpoint, opens her own connector settings, and connects the connector. After she signs in and approves access, it should show as connected.